The growth-pulse skill in Anthropic's small-business plugin warns Claude against manufacturing three actions on a quiet month. If every pulse, the skill's growth report, yields three urgent actions, the owner learns they are filler and stops reading them; its gotchas file says "the credibility of the recommendation is the asset." The good example states that nothing is urgent this week and names one thing worth watching: referral share has grown three months running with no effort behind it.